Before shipping a live view of Claude's reasoning, a developer may ask two things: whether the feature is still in beta, and how it stands under zero data retention (ZDR). Its status is stable. For ZDR it is eligible, though restrictions apply to Covered Models. Both answers describe streaming thinking summaries, the Claude Platform feature turned on by `"display": "summarized"` inside `thinking`.